A multi-agent system can fail without ever crashing: an event gets misclassified or dropped on its way to the right agent, and nothing handles it. Using an LLM to do the routing adds semantic flexibility, though such routers bring failure modes of their own. Anthropic describes this silent failure in its April 2026 post on coordination patterns as the reason routing accuracy matters so much in the publish/subscribe pattern called the message bus.